Used to sending a model name and a prompt in one request, a PHP developer automating a library's catalogue clean-up tries to launch a longer Claude job the same way and gets stuck on what the job should point to.

In Claude Managed Agents, a session needs an agent that already exists, so creating one is the required first step (PHP SDK 1.0.0+):

```php
use Anthropic\Beta\Agents\BetaManagedAgentsAgentToolset20260401Params;
use Anthropic\Beta\Agents\BetaManagedAgentsAgentToolsetDefaultConfigParams;
use Anthropic\Beta\Agents\BetaManagedAgentsAutoPolicy;
use Anthropic\Beta\Agents\BetaManagedAgentsWebFetchToolConfigParams;
use Anthropic\Beta\Agents\BetaManagedAgentsWebSearchToolConfigParams;

$agent = $client->beta->agents->create(
    name: 'Catalogue Cleaner',
    model: 'claude-opus-5-6',
    system: 'You tidy library catalogue records.',
    tools: [
        BetaManagedAgentsAgentToolset20260401Params::with(
            defaultConfig: BetaManagedAgentsAgentToolsetDefaultConfigParams::with(
                permissionPolicy: BetaManagedAgentsAutoPolicy::with(),
            ),
            configs: [
                BetaManagedAgentsWebFetchToolConfigParams::with(enabled: false),
                BetaManagedAgentsWebSearchToolConfigParams::with(enabled: false),
            ],
        ),
    ],
);
```

Only then does `$client->beta->sessions->create` receive `agent: $agent->id`. The create call runs once in setup. Under the `auto` permission policy shown, a tool call can pause for approval; answer `deny` when nobody is watching the run.